**`disableDeepLinkRegistration` in a Claude Desktop on 3P reset**

`disableDeepLinkRegistration` is the key to set when fully resetting a device's Claude Desktop on third-party (3P) state. Set it to `true`, then have each user quit and reopen Claude Desktop, and only afterward delete the app's folders. If you skip this step, Claude Desktop's entries in the operating system can remain on the device after the folders are deleted or the app is uninstalled.